**Is the second terminal only a convenience?**

*Fifteen years of Docker here. The self-hosted Claude Managed Agents quickstart wants two terminals, which looks like hand-holding. Any technical reason?*

Yes: it keeps environment variables from leaking. Both terminals sit in the `compose` directory. The first handles every `docker compose` command, and the second is reserved for the `ant` CLI, where `ANTHROPIC_BASE_URL` points at your local server and `ANTHROPIC_API_KEY` holds the server's own key. If `docker compose up` runs in that second terminal, Compose hands both values to the server, and the server sends its calls to itself instead of the Claude API. The symptoms are a readiness check stuck at `degraded` or turns that all fail. To recover, go to the first terminal, where the base URL isn't set, and run:

```bash
docker compose up -d
```